An event-planning tool already makes single calls to Claude Sonnet 5.6 on Claude Models on Google Cloud (Anthropic managed), choosing the processing location per call. The next feature is an agent that assembles vendor shortlists, and the developer expects to fix the agent's location on the same platform.

Availability of data residency depends on both the API and the platform. For Claude Managed Agents, where `inference_geo` is pinned in an agent's model configuration to set where inference runs, two platforms are listed: the first-party Claude API and Claude Platform on AWS. Claude Models on Google Cloud (Anthropic managed) lists data residency for the Messages API only.

The existing calls can keep sending `inference_geo`. A pinned agent belongs on the Claude API or Claude Platform on AWS, both of which list Claude Sonnet 5.6. On Claude Platform on AWS, sessions run with workspace geo `"us"`, which is not configurable.